A cost spreadsheet that hard-codes cached reads at one tenth of base input is correct for Claude Opus 4.5 and wrong for several newer models. It overstates the rate twofold for Claude Sonnet 5.5, Claude Sonnet 5.6, Claude Opus 5.5 and Claude Opus 5.6, where reads cost 5%. It overstates the rate fourfold for Claude Mythos 5.1, Claude Fable 5.1, Claude Mythos 5.2 and Claude Fable 5.2, where reads cost 2.5%. The prompt caching read rate has to be looked up per model.